Users of a distributed Claude Code slash command can learn about a newer release while running it. If the latest version number is available, the command tests `[ "$CURRENT_VERSION" != "$LATEST_VERSION" ]`. When the two differ, it displays the new and current versions, what has changed, a link to release notes and the way to update, `/plugin update plugin-name`. It does not stop there but proceeds with its normal work. The plugin-dev plugin's command-development skill offers this update-aware template in its marketplace-considerations reference.